**Q: MCP courses on Claude Academy? Already know the basics, want something deeper.**

Take "Model Context Protocol: Advanced topics". It runs 11 lessons, is listed at 1.5 hr, and sits in the "Learn the products" group of Claude Academy. That group has two courses on the Model Context Protocol (MCP). The other is "Introduction to Model Context Protocol", which has 10 lessons and takes 1 hr, so it is a small time cost if you decide to review the introductory material first. Each of the two includes 1 quiz and offers a completion badge. Doing both adds up to 21 lessons and 2.5 hr of listed time.